For a Claude Tag Bundle to be attached to a whole Slack workspace, the request body needs two values: the target type and the workspace's identifier. That identifier begins with `slws_` and runs from 8 to 64 characters. The Claude API's beta Attach Bundle endpoint expects the type as `"slack_workspace"` in `type` and the identifier in `slack_workspace_id`.